A product manager for an invoice-processing tool wants to know how long the agent works each time someone sends it a message. The developers have been subtracting timestamps in application logs. The tool runs on Managed Agents sessions.

The Claude API measures this unit of work in an OpenTelemetry span named `anthropic.session.turn`. A turn is the work that the agent does on a session thread for one trigger, such as a message. It starts when the thread enters the `running` state and ends when the thread leaves that state, so the span's duration is the number that she wants.

The API is the source of this span, so the team needs OpenTelemetry set up with the Claude API, whose spans have the `service.name` value `claude-platform`. The span's kind is `INTERNAL`, which means that a filter showing only `SERVER` request spans would hide it.